**Parent organization credentials don't reach project tags**

An admin working from a parent organization may find that every project tags call returns `404`, including the call that lists tag keys. The fix is to switch to a credential from the organization that actually holds the projects. If calls then return `403` and the error carries no error code, the credential is missing the scope for that request. In both situations, the thing to change is the Admin API key sent to the Claude Admin API's project tags beta.